Gabriel's last day at the consultancy was Friday, and Noor is working through the offboarding checklist. He had a personal monthly ceiling on his Claude Code usage, and she wonders what she must clean up by hand.

On the Claude apps gateway, configured caps remain until they are deleted via the admin API, so Noor should delete any per-user cap, replacing `{id}` with the cap's ID:

```bash
curl -sS -X DELETE \
  "https://claude-gateway.internal.example.com/v1/organizations/spend_limits/{id}" \
  -H "x-api-key: $GATEWAY_ADMIN_WRITE_KEY"
```

Gabriel's spend and identity rows age out on the gateway's retention windows, which an hourly sweep enforces. His spend counters follow `admin.spend_retention_months`, default 13. His last-seen email, display name and groups follow `admin.identity_retention_days`, default 90 days since his last activity.